**Q: If a classifier refusal fallback hands my Claude Fable 5.2 conversation to another model, do I pay for thinking blocks that the other model can't use? Will the call fail?**

No to both. When a conversation leaves Claude Fable 5.2 for another model, Claude Fable 5.1 included, the API drops the thinking blocks that the receiving model can't read. The request succeeds, and the dropped input tokens aren't billed. This applies whether the move came from a classifier refusal fallback, a router switch or a client-side retry.

There is still an indirect cost. The receiving model has to work without that earlier reasoning, so the first turn after the switch can cost more and take longer.